A consultant works for several clients who reach Claude Code through different providers, and she wants one script that tells her whether repeated conversation content is being reused from cache. The `prompt_cache` object in Claude Code's status line JSON does this. The status line runs her script with session data on stdin, and `prompt_cache` summarizes how the session's main conversation is using the prompt cache. Claude Code computes it from the cache token counts in the API's responses, so it works on every provider.

```bash
input=$(cat)
echo "$input" | jq -r '.prompt_cache.hit_ratio // empty'
```

Three conditions apply. The object requires Claude Code v2.1.251 or later, it appears only after the main conversation's first API response, and subagent requests aren't counted in its statistics.